**A single release day: what changed on Claude Platform on September 29, 2025**

September 29, 2025 brought a new model, a pricing change, a new stop reason and two beta features to Claude Platform.

The model was Claude Sonnet 4.5. Anthropic described it at launch as its best model for complex agents and coding, with the highest intelligence across most tasks. That ranking describes the lineup on that date.

The pricing change applied to two cloud providers. Global endpoint pricing was introduced for Amazon Bedrock and for Vertex AI. Developers who called the Claude API directly saw no effect, because Claude API pricing stayed as it was.

The remaining three items all concern context, meaning the material that Claude works from.

- **A new stop reason.** A stop reason is the value that reports why a response ended. The added value, `model_context_window_exceeded`, let developers request the maximum possible number of tokens without first calculating the size of the input.
- **Context editing (beta).** This feature supplied strategies for managing conversation context automatically. Its first release could clear older tool results and tool calls as a conversation approached its token limits.
- **The memory tool (beta).** With it, Claude could store information and consult it across conversations. The tool stopped requiring a beta header on February 17, 2026.

These three address different moments in the life of an agent. Context editing acts while a conversation is growing toward its limits, the stop reason appears when a response ends, and the memory tool reaches from one conversation into another.